Three routes are open to a user asked for a handbook, termination memos or a jurisdiction table during setup: sharing a file path, pasting the contents, or replying "skip for now," which leaves a flagged gap in the configuration to complete afterward. Questions that call for typing or describing something are handled with similar patience, as Claude is instructed to announce "This one needs a typed answer — I'll wait" and hold until a reply arrives. Both instructions belong to the cold-start-interview skill in the employment-legal plugin of the anthropics/claude-for-legal repository.